**Gates in Anthropic's `hillclimb` searches on tau2-bench retail**

Gates are the thresholds that a change had to clear in Anthropic's two tau2-bench retail searches with the Claude API skill's `hillclimb` command (September 6, 2026). The first search, starting from Claude Opus 5 at 76.0%, set a pass-rate floor 2 points lower at 74.0% and rounded it up to 43 of 57 tasks (75.4%) for its verdicts. It also had a 2-task adoption gate. The second search, starting from Claude Sonnet 5, used a floor of 45 of 57 (78.9%) and a 15% cost gate.